A route is what the subdomain of a connector URL must match, in each install of a Claude Enterprise MCP tunnel. Requests for an unknown name don't reach the proxy, so resolve a mismatch by correcting the URL or adding the route. On Docker Compose, the subdomain must also be under `servers` in `config/tunnel-client.yaml`. The end of the URL matters too: it needs your MCP server's path, for example `/mcp`.